To avoid hardcoding a separate workflow for every task, the investment bank OffDeal now writes self-contained instructions that its Claude-based agent, Archie, can put together and apply flexibly. One such set of instructions covers buyer sourcing, and another covers branded presentations. Anthropic's case study reports that the firm calls these modular capabilities "skills."